**What `-1` means for the tool byte-cap parameters**

`tool_use_input_max_bytes` limits tool call inputs and `tool_result_max_bytes` limits tool results on the Compliance API messages endpoint for local sessions (Claude Enterprise sessions on users' machines). Each defaults to 10,000 bytes. The value `-1` selects the server maximum, about 1 MiB for each string. A number above that maximum is clamped to it, and `0` fails with 400 Bad Request.

```bash
curl --fail-with-body -sS -G \
  "https://api.anthropic.com/v1/compliance/apps/sessions/local/clls_01HxKpLmNoPqRsTuVwXyZaBc/messages" \
  -H "x-api-key: $ANTHROPIC_COMPLIANCE_ACCESS_KEY" \
  -H "anthropic-version: 2026-10-21" \
  --data-urlencode "tool_use_input_max_bytes=-1" \
  --data-urlencode "tool_result_max_bytes=-1"
```